**Q: My custom policy already allows the external storage actions for Enterprise Frontier Safeguards on Claude Platform on AWS. Are there organization-level permissions I've overlooked?**

Four more `aws-external-anthropic` actions belong in the policy, each on `Resource: "*"`:

- `GetAccountPrograms` lets you see what Anthropic has approved for your organization.
- `GetAccountWorkspacePolicy` lets you view the organization's policy for new workspaces.
- `UpdateAccountWorkspacePolicy` lets you change that policy.
- `UpdateComplianceSettings` lets you change the Compliance API setting.

The Compliance API setting matters for Enterprise Frontier Safeguards (EFS, in beta). Turning on EFS also turns on Access Transparency for the workspace. When the Compliance API is off, Access Transparency can't turn on and Anthropic refuses the save.